**We run a trusted internal agent and a customer-facing one on Claude Managed Agents. Can their vaults share a workspace, and how should each app authenticate?**

Give them separate workspaces. In Managed Agents (beta), anyone able to start sessions in a workspace can reference that workspace's vaults, so workloads at different trust levels shouldn't keep vaults together.

Then confine each workload to a single workspace. The preferred way, where you can use it, is a Workload Identity Federation rule enabled only in that workspace. Workload Identity Federation issues your application short-lived Claude API access tokens, which leaves no long-lived Claude API key to leak. Failing that, use an API key scoped to the one workspace.